# Code review: a managed-settings.json change for Claude Code

**Change under review:** register an internal plugin marketplace on every machine by adding it to the Claude Code managed settings file, the policy file an organization places at the platform's system path.

```json
{
  "extraKnownMarketplaces": {
    "stable-tools": {
      "source": { "source": "github", "repo": "your-org/stable-tools" },
      "autoUpdate": true,
    }
  }
}
```

**Blocking: invalid JSON.** The comma after `"autoUpdate": true` makes this file unparseable. Claude Code treats that case strictly: if `managed-settings.json` isn't valid JSON, it refuses to start and prints an error naming the file. Shipping this would stop Claude Code on each machine that receives it. The corrected version:

```json
{
  "extraKnownMarketplaces": {
    "stable-tools": {
      "source": { "source": "github", "repo": "your-org/stable-tools" },
      "autoUpdate": true
    }
  }
}
```

**Note: syntax errors and invalid entries fail differently.** Once the file parses, a single invalid entry doesn't take the whole policy down. Claude Code keeps the rest of the file's policy in effect. That means a successful launch shows the JSON is well formed, but it doesn't show that every entry is valid, so check the entries themselves too.

**Note: the `source` object.** The inner `source` value tells Claude Code where the marketplace comes from, here a GitHub repository. `extraKnownMarketplaces` is one of three settings keys that accept marketplace `source` values; `strictKnownMarketplaces` and `blockedMarketplaces` are the other two. If a follow-up change touches those keys, review their `source` values with equal care.